An office manager, Dev, reads channel lists from a team chat integration and complains that the output is full of raw timestamps, bare identifiers and fields he never uses. The developer who built it checks the mcp-builder skill's best practices reference in Anthropic's anthropics/skills repository, which describes a Markdown response format for MCP tools, chosen with `response_format="markdown"` and typically the default. Its purpose is human readability. The tool should use headers, lists and formatting for clarity, convert timestamps into a form people can read, show display names with their IDs in parentheses, and leave out verbose metadata. The complete set of fields and metadata belongs in the JSON format, which tools that return data should also offer.